Access to Claude in Amazon Bedrock widened on April 16, 2026, when Anthropic opened it to all Amazon Bedrock customers. Two models were offered self-serve from the Bedrock console: Claude Opus 4.7 and Claude Haiku 4.5. Requests went to the Messages API endpoint at `/anthropic/v1/messages`, available in 27 AWS regions with both global and regional endpoints.